A developer at a freight-forwarding startup builds a bot for deciding which outside tools staff may link to Claude Enterprise. Guessing from the read permission's name, he asks for `write:connectors`, which isn't the name of the matching scope.

In the Connectors API, which is in beta, the two Enterprise Admin API key scopes are named differently:

- `read:connectors` reads the organization's connectors, what each custom role allows on them, members' connector requests, and blocks.
- `write:connector_requests` approves and denies connector requests, and sets and removes blocks.

His bot shows a pending request next to what the requester's custom role allows, then records a decision. Showing takes the read scope and deciding takes the write scope, which doesn't cover read endpoints, so the key needs both. The primary owner selects them; organization owners are limited to Compliance API scopes.